Sheet music at a community orchestra is catalogued in desktop software that an agent operates by viewing the screen and clicking. While porting it to Claude Opus 5.5 on the Claude API, the developer is unsure whether to carry over the tool's name, the screen dimensions and the beta header.

None of the three is sent. For Claude Opus 5.5, the computer-use tool is declared by type alone, with no beta header, no `name` and no display size:

```json
{"tools": [{"type": "computer_toolset_20260801"}]}
```

Keeping the earlier `computer_20251124` entry would return a 400 on the Claude API for this model. If the orchestra tries Claude Haiku 5.5, `computer_toolset_20260801` is again the type to send, because `computer_20250124` returns a 400 for Claude Haiku 5.5 on the Claude API and Google Cloud.